**Scanning code that is not fully trusted**

Before pointing the Claude Security plugin at code that is not fully trusted, the entire Claude Code session should be placed in a sandbox, since the plugin provides no isolation itself. For this step the plugin's security policy suggests a tool that restricts filesystem and network access at the operating-system level and needs no container. That tool is sandbox-runtime, hosted at https://github.com/anthropic-experimental/sandbox-runtime, whose README covers how to run Claude Code within it.